Sign-off on reserves stays with the insurance team, while Claude takes on the review work around it. Inside Excel, Claude checks that formulas are valid, points out anomalies, and writes draft narratives for filings, working on the team's regulatory filings and actuarial workbooks. Anthropic describes this actuarial review as the insurance use of Claude for Financial Services.